Two developers at different companies are each about to submit a Model Context Protocol (MCP) proposal. One plans to grab the next unused number; the other intends to reuse the number of the GitHub issue where she first floated the idea.

Neither approach applies under SEP-1850, the MCP process proposal created 2025-11-20 (Final, kept as a historical record). The number of a SEP, MCP's proposal document, comes from the pull request that introduces its file, and issue numbers play no part. This removes race conditions around manual numbering, prevents conflicts, ties each proposal traceably to its discussion and keeps review in a single thread.

Each developer drafts `seps/0000-{slug}.md` with `0000` as a placeholder and opens a pull request. Once the number is known, they amend the commit to rename the file `{PR-number}-{slug}.md` and update the header.